**Q: As I read it, ASM has two homes for computed values, and the choice depends on how the value was produced. Have I got that right?**

That matches the decision tree in the field classification guide of the instrument-data-to-allotrope skill (Bio-Research plugin, anthropics/knowledge-work-plugins). For the Allotrope Simple Model (ASM), the branch reads:

```
A COMPUTED VALUE?
├── From other measurements → calculated-data-document
└── From processing algorithm → processed-data-document
```

Origin is the test. A value computed from other measurements, such as a % recovery or a CV%, goes to `calculated-data-document`. A value produced by a processing algorithm, such as integrated peak results or baseline-corrected spectra, goes to `processed-data-document`.